**Limiting models for some roles but not others**

At a property management company, leasing assistants use Claude for short emails and summaries, while analysts do heavier modeling. The organization's owner wants tighter model choices for the assistants only and assumes the restriction must apply to everyone or no one.

Efficient mode for the new unified Claude experience (Chat and Cowork unified, on Enterprise plans) can be scoped either way. When on, it limits members to Sonnet and Haiku models in that experience and starts new sessions on Claude Sonnet 5.5 at low effort, a default Anthropic may update. Other products aren't affected.

Owners have two places to turn it on:

- the Models page, for the whole organization
- a custom role's Models tab, for that specific role

She opens the leasing assistants' custom role and turns it on in that role's Models tab.